One user of an application could read another user's upload if the application passed client-provided file identifiers straight to Claude. The defense is for the application to record which user owns which file, look up the ID on the server, and refuse IDs from untrusted sources. This rule applies to the `file_id` values of the Claude Files API, whose files are not scoped per end user.